To keep a payment-provider key from reaching the wrong server, the author of a pet-boarding booking agent wrote a shell wrapper that checks each URL before sending. Claude Managed Agents offers this control on the vault credential itself, outside the code that the agent runs.

An `environment_variable` credential has a `networking` field with two types. `limited` takes an `allowed_hosts` list, and the real key replaces the sandbox's placeholder only on requests to those hosts:

```json
"networking": { "type": "limited", "allowed_hosts": ["api.payments.example"] }
```

This type is strongly recommended, since it prevents the key from ever being sent to unauthorized hosts. The other type, `{"type": "unrestricted"}`, is the fallback for when the domains can't be enumerated in advance. A single known provider calls for `limited`. The session's environment must also allow the host, through `unrestricted` networking or its own `allowed_hosts`.